**Making an eval safe to kill and restart**

*My laptop dies mid-run sometimes. How do I make a Claude eval runner survive that?*

It takes two mechanisms. First, write each result row to disk the moment its case completes, never in one batch at the end, so finished cases survive the crash. Second, make resume idempotent (safe to repeat with the same result) on the key `(case, rep)`, where a rep is one repetition of a case.

On restart, the runner then skips exactly the pairs already written and runs the rest. If rep 0 of a case finished and rep 1 didn't, only rep 1 runs. This keying also prevents a duplicate-rep row whose score came from one call and whose transcript came from another.